# Terminal behavior in `ant`: what reviewers report and what they skip

REVIEW.md in anthropics/anthropic-cli, home of the `ant` CLI for the Claude Platform, has repository-specific rules on what the tool prints and how it interacts with a terminal. The table compares them.

| Situation | Verdict | Detail |
|---|---|---|
| Text from an agent session's events, an input file or any API field printed unescaped | Important | It applies to any field, not only a name. Accepted routes are the `termsafe` package, `render.Escape`, `timeline.Sanitize` and `%q`. |
| A file added to `unescapedOutputFiles` | Important | The list is in `internal/termsafe/termsafe_test.go`. |
| Control characters in a returned error | Not reported | `cmd/ant/main.go` escapes them when it prints the error. |
| A new credential-carrying request header missing from `sensitiveHeaders` | Important | `--debug` otherwise logs the header in full. The list is in `internal/debugmiddleware`. |
| A new prompt, full-screen view or browser launch with no route for a script | Important | A route is a flag that skips it or an error that names the alternative. |

The first and third rows both concern escaping and differ in where it happens. Text that code prints to the terminal needs one of the four escaping routes. An error that is returned is escaped later, at the point where `cmd/ant/main.go` prints it, so a reviewer has nothing to raise. REVIEW.md also states that escaping for display is not a runtime check of the value.

The list that excuses control characters in errors excuses two housekeeping matters as well. One is the absence of `t.Parallel()` in a test that uses `t.Setenv` or the package-level `Command`. The other is a `bump go sdk` line under Chores in `CHANGELOG.md`.